**How to set up Compliance API alerts for a Claude Enterprise MCP tunnel**

Changes to an MCP tunnel in Claude Enterprise are recorded as activities in the Compliance API when that API is turned on. Alerts on these activities matter because no email arrives from Anthropic when a tunnel's certificate authority (CA) changes. A CA is the certificate Anthropic uses to verify your proxy's server certificate.

1. Confirm that the Compliance API is turned on for your organization.
2. Create alerts for five activity names:

```
tunnel_certificate_added
tunnel_certificate_revoked
tunnel_token_minted
tunnel_token_revoked
tunnel_archived
```

3. Know what each one means. The two `tunnel_certificate_` activities report that a CA was added or revoked. The two `tunnel_token_` activities report that a token was created or revoked, and they cover both kinds: the connect token that authenticates the tunnel client and the setup token. `tunnel_archived` reports that a tunnel was archived.
4. When `tunnel_token_revoked` fires, do not read it as the removal of a CA. Any CA that the revoked token added is still trusted, and only an Owner revoking that CA ends the trust. The activity for that change is `tunnel_certificate_revoked`.
5. Schedule a direct check alongside the alerts, because alerts by themselves are not sufficient. Once after setup and then at regular intervals, print the CA fingerprint of each install of the tunnel. Compare the results with **Certificates** on the tunnel's page, found under **Organization settings > Tunnels** at https://claude.ai/admin-settings/tunnels.

That page and the Compliance API both record an added CA, and both records travel to you through Anthropic's content delivery network (CDN).